**Worked example: a customer threatens to leave over price**

Suppose an account manager hears from a major customer that it will leave unless the price changes, and an answer is due by a fixed date. The skill `what-if-the-tactician-built-this`, part of the Claude marketplace plugin What If the Tactician Built This, names this kind of case in its description as a reason to load it. A renewal ultimatum is another case that it names. The steps below apply the plugin listing's claims to this invented scenario.

**Playing the options forward.** Say the manager's real options are to hold the price or to lower it. The listing says the plugin plays each real option forward to its end state, including how the other side will answer. Here that means following both choices through the customer's reply to where each one finishes.

**Asking for the review.** The manager then asks to have the Tactician take a look, the request that prompts a plain-verdict review. By the listing's account, the review covers four things:

1. *The path.* It identifies the one narrow path that still wins and names that path's deliberate sacrifice.
2. *The order.* Steps that can be reversed go first, and the risky one gets rehearsed.
3. *The stalemate.* If a party will not move, as this customer might not, the review changes the loop.
4. *The handoff.* It sets out the exact execution and marks the point at which a specialist takes over.